**Question: I'm building a small dashboard for our Claude batch jobs. Must I download every result to count successes and failures?**

No, the tallies are on the batch object itself. When you retrieve a batch from the Message Batches API, it includes a `request_counts` field with counts such as `processing`, `succeeded` and `errored`. With the TypeScript SDK:

```typescript
const batch = await client.messages.batches.retrieve(messageBatch.id);
console.log(`In progress: ${batch.request_counts.processing}`);
console.log(`OK: ${batch.request_counts.succeeded}`);
console.log(`Failed: ${batch.request_counts.errored}`);
```

While the batch runs, `request_counts.processing` serves as your progress figure. After `processing_status` reaches `"ended"`, `request_counts.succeeded` and `request_counts.errored` summarize the outcome. To find out which individual requests failed and why, read the results themselves.